Last spring Omar, a shop developer, told Claude Code to stop suggesting its PHP add-on because he rarely used the language. Now he has inherited a large PHP codebase. Offers for other languages still show up, but the PHP one never does.

Omar had picked **Never for this plugin** in Claude Code's **LSP plugin recommendation** dialog, which proposes code intelligence plugins that connect Claude Code to a language server. That choice is stored per plugin in a list named `lspRecommendationNeverPlugins` inside `~/.claude.json`, Claude Code's own configuration file. Each entry is an id in the form `name@marketplace`.

To be offered the plugin again, he removes its id from that list. For the official PHP plugin, the id is:

```
php-lsp@claude-plugins-official
```

The plugin's binary, `intelephense`, has to be on his `PATH` for the dialog to offer it.